A project planner at a retailer is drafting a schedule for an agent build and has assumed that data and system connections will be ready on day one. A colleague asks whether that assumption holds up in real deployments.

Anthropic's December 14, 2026 article "Don't let infrastructure slow down your agent build" reports that it usually didn't. When Anthropic asked 15 of its forward deployed engineers about their recent deployments, 14 said the infrastructure the agent needed wasn't in place when work began.

The article gives two examples of the wait. On one project, data access took about five months. On another, production MCP servers, the servers through which an agent reaches a company's systems, took about two months. These figures come from individual projects, but they give the planner grounds to list data access and system connections as scheduled dependencies.